Business teams that want a custom application but lack coding expertise can describe it in natural language prompts and have it built on a platform that uses Claude through Google Cloud's Vertex AI. The platform and the company behind it are called Spring.new, which Anthropic profiles in a customer story as a small company located in North America that uses the Claude Platform.